To get the `anthropic` Python SDK's OpenTelemetry spans (beta) into your observability backend, put the backend's OTLP (OpenTelemetry Protocol) endpoint in the environment variable `OTEL_EXPORTER_OTLP_ENDPOINT` and its auth header in `OTEL_EXPORTER_OTLP_HEADERS`. A check on the first variable lets you export only when an endpoint is configured. The class that picks up both variables is `OTLPSpanExporter`, attached to your tracer provider through a `BatchSpanProcessor`.

```python
import os
from opentelemetry import trace
from opentelemetry.exporter.otlp.proto.http.trace_exporter import OTLPSpanExporter
from opentelemetry.sdk.resources import Resource
from opentelemetry.sdk.trace import TracerProvider
from opentelemetry.sdk.trace.export import BatchSpanProcessor

provider = TracerProvider(resource=Resource.create({"service.name": "otel-cookbook"}))
if os.environ.get("OTEL_EXPORTER_OTLP_ENDPOINT"):
    provider.add_span_processor(BatchSpanProcessor(OTLPSpanExporter()))
trace.set_tracer_provider(provider)
```